An open-source maintainer doubts that AI can do more than fill in small snippets. During a meetup discussion she asks for a named project in which an AI tool wrote nearly all of the code.

"rulesync" is such a project. Classmethod, a Japanese cloud integrator, developed rulesync as an open-source project for its development workflows. According to Anthropic's customer story, 99% of the rulesync codebase was implemented using Claude Code, an AI coding tool with a command-line interface.

The percentage belongs to that one project and describes its codebase, so it says nothing about the share of Classmethod's other code. The story listed rulesync among its examples of what Classmethod achieved with small teams, next to long-standing backlog items that were finally completed.